# Errata: four corrections to an internal wiki page on signing in with Claude

An engineering team kept notes on signing in with Claude, a beta feature whose endpoints, parameters, and behavior can change. Four of the notes were wrong. Each one appears below with its correction. The discovery document mentioned here is the configuration published at `https://identity.anthropic.com/users/.well-known/openid-configuration`.

**"Everything lives on `auth.claude.com`."** Two hosts are involved. The authorization, pushed authorization request, and token endpoints are on `auth.claude.com`. The issuer (`https://identity.anthropic.com/users`), the discovery document, and the key set are on `identity.anthropic.com`. When an endpoint you need is absent from the discovery document, take it from the general OAuth endpoint URLs.

**"Paste the signing keys into the config file."** Don't hardcode them. Read `jwks_uri` from the discovery document and fetch the keys from there. Its value is `https://identity.anthropic.com/users/jwks.json`.

**"ID tokens can arrive signed with `PS256` or `ES512`."** The author read the wrong list. `id_token_signing_alg_values_supported` holds only `ES256` and `RS256`, and an app uses one of them. `PS256` and `ES512` belong to `token_endpoint_auth_signing_alg_values_supported`, which covers how a client authenticates at the token endpoint. That list has twelve entries: `ES256`, `ES384`, `ES512`, `ML-DSA-44`, `ML-DSA-65`, `ML-DSA-87`, `PS256`, `PS384`, `PS512`, `RS256`, `RS384`, and `RS512`.

**"We can choose the `public` subject type."** The field `subject_types_supported` does show both `public` and `pairwise`. Even so, the `sub` claim that an app receives in the ID token is pairwise in every case, so code needs no branch for the other type.